Role-based bundles organize an enterprise's Agent Skills around the jobs people hold. Each bundle corresponds to one organizational role, such as sales, engineering or finance, and its purpose is to keep the set of Skills active for a given user focused. One rule decides membership: a bundle should contain only the Skills relevant to that role's daily workflows. A Skill that the role does not use in its daily work stays out of the bundle, even when it is approved for use elsewhere in the company.